**`view`, `str_replace`, `end_turn`: a syntax fix from start to finish**

`view` and `str_replace` are two commands of the Claude API text editor tool (`str_replace_based_edit_tool`): the first reads a file, and the second swaps one string for another. In an example where a user reports a syntax error in `primes.py`, `claude-opus-5-6` uses them in that order. It views the file, requests a replacement that adds the colon missing from the `for` loop on line 19, and then sends a last response with `stop_reason: "end_turn"`. That response holds one text block explaining the change and no further tool call.